**Design note: what passes between orchestrator and workers**

In the orchestrator-workers pattern, covered by a Claude Cookbook recipe from December 19, 2024, a central LLM (the orchestrator) analyzes each task, dynamically picks the most valuable subtasks, delegates them to specialized worker LLMs and synthesizes their combined results. The recipe's Python example turns a product description request into marketing variations for different audiences, with worker task descriptions generated on the fly. Three design choices govern the handoffs.

**The plan is XML.** The format was chosen because it is reliable and friendly to language models. The function `parse_tasks()` scans the plan one line at a time and converts every `<task>` block, with its `<type>` and `<description>`, into a dictionary. A missing type becomes `"default"`; a missing description causes the task to be dropped.

**Workers see the whole job.** Each one receives the original task, its subtask type and description, and any additional context:

```python
worker_input = self._format_prompt(
    self.worker_prompt,
    original_task=task,
    task_type=task_info["type"],
    task_description=task_info["description"],
    **context,
)
```

Here `_format_prompt` fills the worker's prompt template. Pairing the original task with specific instructions improves the worker's context.

**Worker output is checked.** Responses are validated, and an empty one is caught and handled.

The structure has costs. Multiple LLM calls add overhead, so avoid it when latency is critical. Simple, single-output tasks gain only unnecessary complexity from it, and subtasks that are predictable enough to pre-define belong in simpler parallelization.